**Joining old and new Claude Enterprise exports on product**

A data warehouse that holds rows from the legacy Claude Enterprise reports next to rows from the beta Usage and Cost Analytics API can end up with Claude Tag usage under two labels. Older rows spell the product with a hyphen, `"claude-tag"`, and newer rows use an underscore. Existing request filters need no edit, since `products[]` in the newer API recognizes both. The value to expect in new responses is `product: "claude_tag"`.